Rather than renting new servers, the developer of a comic-book lettering tool wants her Claude agent's image scripts to run in the Cloudflare account she already uses. She has started sketching the plumbing from scratch.

A published guide can save her that effort. What she is building is a self-hosted sandbox for Claude Managed Agents (beta): Anthropic runs the agent, and a worker on infrastructure she controls executes its tool calls. Cloudflare publishes its own guide for this:

```text
https://developers.cloudflare.com/sandbox/claude-managed-agents/
```

Had her account been elsewhere, provider-published guides also exist for AWS Lambda MicroVMs, GKE Agent Sandbox, Vercel and Fly.io. The Fly.io guide lives at `https://docs.sprites.dev/integrations/claude-managed-agents/`, and the GKE Agent Sandbox one is in the `GoogleCloudPlatform/kubernetes-engine-samples` repository on GitHub. These guides come from the providers and cover their own platforms.